A procurement analyst at a manufacturing firm keeps downloading supplier contracts from Box and pasting their text into Claude Desktop. Her company runs Claude Desktop on third-party inference, and she asks IT whether Claude could reach those files itself.

It can, through the Box connector. When Claude Desktop is deployed on third-party inference, Claude works with an organization's Box content through Box's remote MCP server, which lives at `https://mcp.box.com`. Two pieces have to be in place first. A Box admin creates an OAuth client for the server, and every device gets a client secret helper script, a small script that hands the app that client's secret. After an admin adds the server entry, the analyst adds Box in Claude Desktop and signs in to Box in her browser.